**Calls that need nothing more from you**

Already answered, already confirmed, unreachable, or due to be closed by the server: a call in any of these states is dropped when a client reconnects to a Claude Managed Agents session with async tools (beta). "Answered" means a result exists on the calling thread. "Confirmed" applies to built-in or MCP calls with a confirmation on the calling thread. "Unreachable" means the thread is `terminated` and takes no more input. The last group comes from an idle thread whose most recent `session.thread_status_idle` event has `retries_exhausted`.